**Driving Claude Code from your own program or pipeline**

A developer who wants Claude Code's tools, agent loop, and context management inside automation uses the Agent SDK. The choice of form depends on how much control the job needs. A shell script or a CI/CD step can call the SDK's CLI, `claude -p`. An application that needs full programmatic control, for example to decide tool approvals through a callback, handle native message objects, or receive structured outputs, uses the Python package or the TypeScript package.